**Q: What does the close-month skill in Anthropic's small-business plugin actually do, start to finish?**

The close-month skill, part of the small-business plugin in the GitHub repository anthropics/knowledge-work-plugins, runs month-end as a chain of three other skills in a fixed order. First, `month-end-prep` reconciles the ledger against every connected payment processor and writes the profit-and-loss (P&L) narrative. Second, `cash-flow-snapshot` refreshes the 30/60/90-day forecast from the newly closed numbers instead of the raw ones. Third, `report-builder` publishes and distributes the close packet, which combines the results of the first two steps. The skill summarizes the sequence as "Close, then forecast off the closed books, then publish. The ordering is the product."